**Q: I've got a pile of holiday pictures and I'd love to put a handful of them together on one page. Someone mentioned the Photo Album Builder plugin for Claude. What does it actually do, and how many pictures can go in?**

Photo Album Builder, a plugin by MegaScenes, helps you pick between 2 and 14 photos from your library. It then exports that selection as one finished album sheet, meaning a single composed page holding all the chosen pictures. According to its listing, the sheet comes in one of two layouts, a grid or a strip. The result is saved in your MegaScenes account. For your holiday pictures, a selection of 8 would fit on a sheet, while 20 would be over the limit of 14.